Vocal Remover is a plugin in the Claude marketplace, made by MegaScenes. It works on a song taken from the user's MegaScenes library and splits it in one of two ways. The first produces two files, one holding the instrumental and the other holding the vocals. The second divides the song further, into six stems, meaning six separate parts of the track.